A field ecologist keeps a season of sensor readings in a folder on her MacBook and would like Claude's analysis scripts to run there, beside the spreadsheets. Claude Science (beta) runs code in the cloud by default, but it can also run code on your own Mac, Linux computer, or Windows PC through the Claude desktop app. On an Enterprise plan, an admin has to turn this on first.

To help protect a Mac or Windows PC, the code runs by default in a virtual machine, kept separate from her other software and from any files she hasn't added. She opens the Claude desktop app and adds the readings folder from the + menu. Code in that chat can then read the folder's files and save results into it.